**Nobody touched the deployment, so why was it blocked?**

On some older releases of the `ant` CLI, `ant apply` could reject a Claude API deployment that no one had edited, because it treated the response's `async_tools` field as a change. Updating avoids that false alarm. Refusals can still occur afterward: a pause or unpause since the last apply blocks the deployment, and a server-side pause following a failed run counts. In those cases, check for other changes to your resources every time and use `--force` for that one run only. The version to update to is 2.18.0 or later.